`docs/usage-guide.md` and `docs/upgrade-guide.md` were two files in the claude-cookbooks version of the Claude Managed Agents self-hosted sandboxes examples. Both were removed when the examples moved to the claude-quickstarts repository. In the quickstart, each provider's README serves as its own runbook and covers four steps: setting up, deploying, registering the webhook and testing.